**Q: I'm new to this. When the fact-checking skill in the Content Writer Skills - Automations.app plugin finds a statement with nothing backing it up, what happens?**

It flags the statement. The skill is named content-fact-check, and the plugin's listing in the Claude marketplace says it flags unsupported assertions without inventing missing evidence and without silently approving publication. An unsupported statement is therefore marked as unsupported, and the gap is not filled with made-up support. The audit covers five parts of a draft: its claims, citations, calculations, quotations and scope.